The Limble CMMS MCP connection should be planned as read-only, according to the access-ladder reference in Anthropic's Claude for Manufacturing plugin. The reason is that write scope for closing out or updating work orders isn't confirmed in Limble's public setup guide, a ceiling the reference says to state up front. This is why the plugin's `breakdown-diagnosis` skill produces a draft that the technician applies rather than updating the ticket itself. If write access turns out to be available, the reference treats that as an upgrade, not a redesign.